A freelancer tests a Zoom note-taking app on Windows by joining a colleague's meeting as an ordinary participant. The step that should turn speech into text returns an error, and he wonders what is missing. In the Zoom Meeting SDK for Windows, that step is `IClosedCaptionController::StartLiveTranscription()`, which starts the live transcription service, meaning automatic speech-to-text with optional translation. It returns an `SDKError`. The Zoom plugin's example prints the error when the value is not `SDKERR_SUCCESS`, and its comment at that spot reads "May need host permission". The comment names host permission as a possible cause of the failure, so it is one thing for him to check.

```cpp
// g_captionController is the IClosedCaptionController*
SDKError err = g_captionController->StartLiveTranscription();
if (err != SDKERR_SUCCESS) {
    std::cerr << "Failed to start transcription: " << err << std::endl;
    // May need host permission
}
```